A school office has old timetabling software with no API, so a developer wants Claude to look at the screen and enter room changes itself. Sample code copied from an earlier project declares the tool as `computer_20251124`, and Claude Sonnet 5.6 on Claude Models on Google Cloud (Anthropic managed) rejects it.

The capability is computer use, and the platform supports it. The problem is the tool version. Claude Sonnet 5.6 and Claude Opus 5.6 both reject `computer_20251124` here and need `computer_toolset_20260801`, so switching between those two models does not help; changing the version does. Claude Fable 5.2 and Claude Mythos 5.2 reject the older version on this platform as well.

Beyond these cases, which tool versions the platform accepts is unconfirmed, so any other pairing of model and version should be tested before the office relies on it.